A math homework helper has thinking enabled so that Claude reasons before it answers. The developer notices that output token counts are larger than the visible answers suggest and that they swing from one problem to the next. She had sized `max_tokens` for the answer text alone.

On the Claude API, thinking tokens are a subset of the `max_tokens` parameter, so that value has to cover both reasoning and reply. They also count toward the context window (the text Claude can reference while responding), are billed as output tokens, and count toward rate limits.

The swings are expected with adaptive thinking, in which Claude determines its thinking allocation dynamically, so usage varies from request to request. She should set `max_tokens` with room for thinking and plan costs and rate limits around a variable amount.